A brand or research team that wants to know what young consumers think can put the question to Claude and have it answered from brand mentions, demographic data and real responses. That material comes from Cafeteria's research on young consumers, a group the company calls Gen Next. The link between Claude and that research is the Cafeteria connector in the Claude marketplace. The team needs a Cafeteria account, and it sees only responses that its organization can access.